`input_schema` is the JSON Schema part of a custom tool declaration in Claude Managed Agents (beta). It sits beside `type`, `name`, and `description` in an entry of the `tools` list that you pass to `client.beta.agents.create`. This Python example declares `get_weather` with one required string property, `city`:

```python
agent = client.beta.agents.create(
    name="weather-agent",
    model="claude-opus-5-6",
    system="You are a concise weather assistant.",
    tools=[
        {
            "type": "custom",
            "name": "get_weather",
            "description": "Get the current weather for a city.",
            "input_schema": {
                "type": "object",
                "properties": {"city": {"type": "string"}},
                "required": ["city"],
            },
        }
    ],
)
```